A user who points at a folder of documents and asks for a comparison, or who says "build a grid", "batch review", "review grid", "give me a spreadsheet of", "extract these fields from these contracts" or simply "tabular review", is making the kind of request one skill in Anthropic's `claude-for-legal` repository names as its trigger. That skill, which builds a table with a row for each document and a column for each data point, is `tabular-review` in the `corporate-legal` plugin, invoked as `/corporate-legal:tabular-review`.